Updating boards, smartly assigning tasks and visualizing progress with insights can be done from a Claude conversation, along with managing work and running projects more generally. Anthropic attributed these abilities to one of the interactive connectors it announced on January 26, 2026, tools that open in the chat through MCP Apps. That connector is monday.com.